**I've never set an AWS region for `AnthropicBedrock` and it always just worked. What happens if I leave it that way on Anthropic's Python SDK 1.0?**

It will raise an error. It worked before because `AnthropicBedrock` used to default to `us-east-1` when no AWS region was configured. Python SDK 1.0 drops that fallback: with no region configured, `AnthropicBedrock` raises an error instead of choosing `us-east-1` for you. Any deployment that depended on the old default needs a region configured before the upgrade. This is one of the changes in a release that Anthropic labels as breaking, and the migration guide shows a before-and-after snippet for it.